**Q: Evernote plugin for Claude: attachments supported? Which tools?**

Attachments work in both directions. The Evernote plugin's listing in the Claude marketplace says that attached files can be downloaded and new ones uploaded through the Evernote MCP server, the component that connects an Evernote account to AI tools. Two of the listed tools deal with attachments: `get_attachment` and `finalize_attachment`. The listing also counts attachments among the things that can be fetched for a note, together with the note's full content and its tags.